**`tasks.requests.tools.call` and `execution.taskSupport`**

`tasks.requests.tools.call` was a method-level capability in the experimental tasks of the Model Context Protocol `2025-11-25` specification, declaring that `tools/call` MAY be task-augmented. Alongside it, the tool-level field `execution.taskSupport` declared whether a particular tool accepted the augmentation. Clients opted in with a `task` parameter but MUST NOT include it where the method or tool lacked task support. A client therefore had to call `tools/list` first and could not attach `task` to every request. SEP-2663 (created 2026-04-27) calls this handshake fragile.